Developers who want a prebuilt video chat interface for the Zoom Video SDK can turn to Zoom's UI Toolkit, which has an official sample for each of four front-end choices. In Vue.js it is `videosdk-zoom-ui-toolkit-vuejs-sample`, in Angular `videosdk-zoom-ui-toolkit-angular-sample`, in React `videosdk-zoom-ui-toolkit-react-sample`, and in vanilla JavaScript `videosdk-zoom-ui-toolkit-javascript-sample`. According to the Zoom plugin in Anthropic's knowledge-work-plugins repository, the prebuilt UI itself is in `videosdk-zoom-ui-toolkit-web`.